Helen administers 200 Windows PCs for a logistics company. She has been generating a separate folder list for each employee because every work folder has a different username in its path. When she tried her own variable, `%TEAMSHARE%`, the folder never became available to Claude.

One list can serve everyone in Claude Desktop on 3P (third-party). A `path` in the managed key `allowedWorkspaceFolders`, which lists the folders Claude can use, may start with `~` or with one of these tokens, each expanded per user: `%OneDrive%`, `%OneDriveCommercial%`, `%OneDriveConsumer%`, `%APPDATA%`, `%LOCALAPPDATA%`, `%USERNAME%` or `%XDG_DOCUMENTS_DIR%`.

```json
{
  "allowedWorkspaceFolders": [
    { "path": "%OneDriveCommercial%\\Shipments" }
  ]
}
```

Her `%TEAMSHARE%` entry failed because any other variable adds no folder. A supported variable that is unset for a given user adds no folder either.